**Quoting a house move from 250 photos**

A moving company asks customers to photograph every room, then wants one Claude request to list the furniture. Elif tested by hand on claude.ai and was stopped at 20 images per turn.

The Claude API allows far more: up to 600 images per request, or 100 for models with a 200k-token context window, where Elif would split the set. Above 20 images, a lower per-image dimension limit applies to every image in the request. Resizing so that neither side exceeds 3,000 px stays under it on all platforms.

Files must be JPEG, PNG, GIF or WebP. Size limits cover both levels: each image can be 10 MB base64-encoded on the Claude API (5 MB on Amazon Bedrock), and a whole request 128 MB on the first-party Claude API. Uploading with the Files API and referencing each `file_id` keeps the payload small.